The Intuit QuickBooks plugin in Claude, which uses a new Intuit QuickBooks connector, can be adopted by people who already use the older QuickBooks connector. They add the plugin and sign in with their Intuit account. Anyone who uses QuickBooks Labs needs to sign in again. The plugin is available in the United States on web and desktop, and on Team and Enterprise plans an Owner or Primary Owner has to add the plugin and connector first.